A manufacturing engineer reviewing Anthropic's claude-for-manufacturing plugin (in the anthropics/claude-plugins-official repository) wants to know where each skill gets its plant data: one shared file, or the separate system exports. The plugin's consolidated dataset contract settles it. The `data-consolidate` skill emits one working file, an Excel workbook with one tab per entity in its v1 format, and every data-dependent skill reads that dataset rather than the raw sources.

Three skills also read a raw export, and the contract calls both halves deliberate. `root-cause-capa` reads the historian export for sensor traces and the quality export for measurements as recorded. `ncr-writeup` reads the quality export too. `daily-production-report` treats the dataset as its primary input and reads the plan, output and downtime exports alongside it. The dataset is the default source for these skills, though not the only one.